# Thinking Modes and Effort Defaults: Claude Sonnet 4.6 Beside Newer Models

Two thinking modes appear in Claude model specifications. With *adaptive thinking*, the model itself decides how much to think, and the developer steers that decision through the effort parameter. *Extended thinking* is the manual mode of earlier models, controlled by `budget_tokens`. Claude Sonnet 4.6 supports adaptive thinking, and extended thinking is deprecated on it, so new work on this model belongs on the adaptive mode.

Because effort steers adaptive thinking, its default matters to any request that leaves the parameter unset. On the Claude API, Claude Sonnet 4.6 defaults to `high`. Only one model in the current lineup shares that default:

| Model | Thinking | Default effort | Input / output per million tokens | Knowledge cutoff |
| :-- | :-- | :-- | :-- | :-- |
| Claude Fable 5.2 | Adaptive, always on | `high` | $8 / $40 | June 2026 |
| Claude Opus 5.6 | Adaptive, always on | `medium` | $4 / $20 | October 2026 |
| Claude Sonnet 5.6 | Adaptive, always on | `medium` | $2 / $10 | October 2026 |
| Claude Haiku 5.5 | Adaptive | `medium` | From $0.10 / $0.50 | June 2026 |

Consider an application that never sets effort and swaps Claude Sonnet 4.6 for Claude Sonnet 5.6. Its requests go from `high` to `medium` effort on the Claude API without any other edit, and adaptive thinking becomes always on. The price falls from $3 / $15 to $2 / $10 per million tokens, and the reliable knowledge cutoff advances from August 2025 to October 2026. Capacity stays the same: Claude Sonnet 4.6 and all four current models offer a 1M-token context window and 128K max output.